**Is PKCE optional for a server-side app using Sign in with Claude?**

*I've always thought PKCE was just for mobile and single-page apps. My back end authenticates itself, so can I skip it?*

No. Sign in with Claude (in beta) requires Proof Key for Code Exchange (PKCE) with the `S256` method. You create a random code verifier for each sign-in and compute its `S256` hash, called the code challenge. The authorization URL carries that hash as `code_challenge`, alongside `code_challenge_method=S256`. The verifier itself stays out of the URL: store it with the user's browser session and send it later, when exchanging the code for an ID token. In Python:

```python
import secrets
from authlib.oauth2.rfc7636 import create_s256_code_challenge

code_verifier = secrets.token_urlsafe(64)  # not in the URL
code_challenge = create_s256_code_challenge(code_verifier)
```